Two partners at a landscape design studio disagree. One wants AI to produce client proposals from start to finish, and the other wants it kept out of design work entirely. Both assume that either the person or the machine must do the job. The Claude Academy course "AI Fluency: Framework and Foundations" takes a third position: the most powerful outcomes emerge when humans and AI build on each other's strengths. Its AI Fluency Framework supplies a way to act on that. Through Delegation, the competency of deciding what work to do with AI versus independently, the partners can split a proposal into parts and choose where AI joins in. Their own expertise and judgment remain the foundation of the collaboration, and they critically evaluate what the AI contributes, which the framework calls Discernment.